Meeting Prep Agent is a plugin listed in the Claude marketplace on claude.com. Its listing sums it up in one line: "Briefing pack before every client meeting". Five components are included with it: client-report, client-review, investment-proposal, pptx-author and meeting-prep-agent. The last of these shares its name with the plugin and is the component that builds the briefing pack itself.